Admin API keys have no device attached to them, and that matters for claude.ai projects in the new projects experience that are restricted to registered, trusted devices. A request for such a project's tags through the project tag endpoints (beta) fails just as it would if the project had been deleted, with a `404`. A cleanup script that drops a project from its records on every `404` could end up dropping a protected project that still exists.